A developer benchmarking a warehouse-scheduling assistant wants every test call to run its model inference in the same part of the world, so that location stays constant between runs. Her harness calls Claude through her company's AWS account, and so far it says nothing about where inference happens.

Claude Platform on AWS, the Anthropic-operated Claude service accessed through AWS, has a request parameter for this: `inference_geo`. Setting it pins inference, the step in which the model produces its output, to a specific geography.

The parameter is set for each request. In her harness, the practical place for it is the shared function that builds every call, so that each benchmark request carries `inference_geo` with the geography she has chosen and no test case goes out without it.